**Q: I always figured shell variables stay out of the containers unless I put them in `.env`. A colleague insists I clear some Anthropic ones before touching our self-hosted Claude Managed Agents stack during a rollback. Overkill?**

Your colleague is right. If `ANTHROPIC_BASE_URL`, `ANTHROPIC_API_KEY` or `ANTHROPIC_AUTH_TOKEN` is set in your terminal, Docker Compose passes the value to your server, and the server uses it for model calls. Clear all three in the terminal where you run Compose commands:

```bash
unset ANTHROPIC_BASE_URL ANTHROPIC_API_KEY ANTHROPIC_AUTH_TOKEN
```

Do this before you redeploy the old release, and again later when you put the idle cleanup limit back with `docker compose up --build -d`.